# Flash cards: provider settings for self-hosted Claude Managed Agents

Each card concerns the settings of a self-hosted Claude Managed Agents server. Cover the back and answer from memory.

**Front:** Which setting picks where model calls go?
**Back:** `inference.provider` (`CMA_INFERENCE__PROVIDER`). It is `anthropic` unless you choose `bedrock`, `vertex`, `foundry`, or `gateway`.

**Front:** Name the three `bedrock`-only settings.
**Back:** `inference.api`, `inference.list_models`, and `inference.model_id_prefix`.

**Front:** What does `inference.model_fallback` add, and for whom?
**Back:** For `anthropic` only, and `true` by default, it asks for server-side fallback through a `fallbacks` field and the header `anthropic-beta: server-side-fallback-2026-07-01`. A proxy named in `ANTHROPIC_BASE_URL` might reject either one. After a `400` or `422` from it, the server retries without them.

**Front:** Who uses `inference.region`, and who requires it?
**Back:** `bedrock` and `vertex` use it. `vertex` requires it, as a location in Google Cloud's Agent Platform. `bedrock` otherwise takes the Region that the AWS SDK's default chain finds.

**Front:** When may `inference.project_id` be omitted?
**Back:** It is a `vertex`-only setting, and it's optional only if the Google credential names a project.

**Front:** What are the values in `inference.model_id_overrides`?
**Back:** Exact provider IDs on `bedrock` and `vertex`, and deployment names on `foundry`. The map applies to those three providers and is file only.

**Front:** Can `inference.foundry.resource` and `inference.foundry.base_url` both be set?
**Back:** No. The first names the resource reached at `https://<resource>.services.ai.azure.com/anthropic`. The second supplies a different address, such as a proxy, that ends in `/anthropic`.

**Front:** Why can a `bedrock` agent use a model newer than the server?
**Back:** `inference.list_models` is `true` by default, so the server reads Amazon Bedrock's lists of Claude models.